**"This host stops Claude Code after 1 hour when no one is connected."**

A line like this opens a Claude Desktop SSH remote session on a host that has an unattended time limit. It tells the user how long the Claude Code engine on the host can keep going with no Claude Desktop connection, one hour in this example. Root sets such a limit on a Linux host in `/etc/claude-desktop-ssh/settings.json`, and it requires Claude Desktop 6.6395.0 or later on each device that connects.